# Timeline of a Zoom Video SDK Command Channel on Linux

The command channel of the Zoom Video SDK carries custom messages between participants. The Linux example in the Zoom plugin (`partner-built/zoom-plugin` in the `anthropics/knowledge-work-plugins` repository) lays out its life in five stages.

**Stage 1: joining.** The application calls `joinSession()`, and the command channel connects automatically.

**Stage 2: readiness.** Once the channel is usable, the callback `onCommandChannelConnectResult(true)` fires on the delegate, the object deriving from `IZoomVideoSDKDelegate` that receives SDK callbacks. The example's `BotDelegate` hands the result to its `CommandHandler` helper and sends a greeting to everyone only if the connection succeeded:

```cpp
void onCommandChannelConnectResult(bool isSuccess) override {
    m_cmdHandler->OnConnectResult(isSuccess);
    if (isSuccess) {
        // Channel ready — safe to send commands now
        m_cmdHandler->SendToAll("{\"type\":\"hello\"}");
    }
}
```

Sending before this moment explains a common failure. The plugin's troubleshooting notes say that when commands are not received, the channel has not connected yet, and they advise waiting for `onCommandChannelConnectResult(true)` first.

**Stage 3: sending.** Commands go out through `sendCommand`.

**Stage 4: receiving.** Incoming commands arrive in the `onCommandReceived(sender, command)` callback, which `BotDelegate` passes along to the helper:

```cpp
void onCommandReceived(IZoomVideoSDKUser* sender, const zchar_t* strCmd) override {
    m_cmdHandler->OnCommandReceived(sender, strCmd);
}
```

**Stage 5: leaving.** The channel disconnects when the participant leaves the session.

All five stages take place inside one session. The channel is session-scoped, meaning that it links only participants of the same session and does not span different sessions.